Two people running the same registered app present nothing in their credentials that says who they are, because Anthropic has verified only that each installation is a genuine, unmodified build. Rules that depend on the user therefore belong in your app's code. The credentials are limited in other ways as well: each is tied to your workspace, lasts 1 hour, and can do no more than send messages and count tokens. These are App Attest access tokens, obtained through `.appAttest` in Claude for Foundation Models, a beta Swift package for Apple platforms.